**`inspection-to-capa` without the plant's 8D template**

Step 6 of the `inspection-to-capa` skill in Anthropic's Claude for Manufacturing plugin drafts the 8D, the eight-discipline report whose parts run from D1 to D8. If the plant's own 8D template is unavailable, the skill tells Claude to use the standard eight-discipline structure and to flag that the controlled template was unavailable.